A Claude Code Remote Control server (the process that serves local sessions to other devices) that halts at startup and prints a list of valid modes was given an unrecognized permission mode. The word `manual` doesn't cause this, because it counts as another name for `default`. To pick the permission mode to begin with, such as `acceptEdits`, pass a valid value to the `--permission-mode` flag after `remote-control`:

```bash
claude remote-control --permission-mode manual
```